**Same host, different port: allowed for the token URL?**

*Claude Enterprise, MCP tunnel. Members sign in at `https://login.example.corp/authorize`, and our token service is public at `https://login.example.corp:9443/token`. The hostname matches, so we're fine?*

No, the port makes it a different origin. In **Tunnel OAuth configuration**, the connector setting that holds your OAuth URLs, **Token endpoint** and **Registration endpoint** take one of two kinds of `https://` URL. One is a URL under `tunnel.anthropic.com`. The other is a public URL that Claude can reach, whose scheme, host, and port all match **Authorization endpoint**. The rule is narrow because these URLs receive the token exchange and the client credentials from Claude. Route the authorization server through the tunnel and enter the token path on that route's hostname, as in `https://auth.abc123.tunnel.anthropic.com/token`.